# Questions and Answers: Commerce Agents Built on Claude

**Who uses Claude for commerce agents?**
According to Anthropic's announcement of its commerce agent blueprint, a set of reference implementations for building such agents, many of the largest retailers, marketplaces, e-commerce platforms and travel companies in the world use Claude to build agents that make shopping easier. Shopify and Priceline are the enterprise customers it names. Their agents let consumers describe what they want in plain language and then find, compare and buy it.

**What results have retailers seen?**
Anthropic reports that, among retailers running shopping agents on Claude, carts have been up to 35% larger and shoppers have been 60% more likely to finish a purchase.

**Does the blueprint's shopping agent handle anything besides finding products?**
Yes. It can take customer service questions within the conversation the shopper is already having. Order whereabouts, the steps for a return or exchange, and the terms of the refund policy are Anthropic's examples. The customer gets the answer there and is not redirected to a support page.

**Is there an agent for store staff?**
There is. The blueprint's merchant agent serves the people operating the store and answers from their own data. It can report on what is and isn't selling, monitor inventory and flag trouble proactively, and recommend prices and promotions using the store's sales history. It can also draft marketing campaigns for products that need to move.

**What kind of inventory problem might the merchant agent flag?**
Anthropic's example is an item that is close to selling out before a promotion begins.